Claude Cowork, where a user describes a task and Claude works on it, is offered on desktop, web, mobile, and in the Claude in Chrome side panel. It requires a paid plan: Pro, Max, Ultra, Team, or Enterprise. Claude Desktop for macOS, Windows, and Linux (beta) includes Cowork on all paid plans. On web and Claude Mobile, Cowork is available on Pro, Max, Ultra, and Team plans, with Team in beta, and on Enterprise plans only when an owner enables it.